Hana is an architect at a logistics software firm weighing three AI projects: long parallel jobs, a pipeline that reacts to incoming events, and a research effort where discoveries feed one another.

Anthropic's article "Building multi-agent systems: When and how to use them" describes a coordination pattern for each:

- **Agent teams:** a coordinator assigns work to teammates that persist across assignments. Use it for parallel, independent, long-running subtasks.
- **Message bus:** agents publish and subscribe through a router. Use it for event-driven pipelines with a growing set of agents.
- **Shared state:** agents read and write a shared store directly, with no central coordinator. Use it for collaborative work where agents build on each other's findings.

Hana assigns the long jobs to a team, the event pipeline to a message bus since she expects to add agents, and the research to shared state.